**When I re-price Managed Agents token counts by hand, do cached tokens just cost the normal input rate?**

No, each cache category has its own price. Writes to the 5-minute cache bill at 1.25x the model's input rate, writes to the 1-hour cache bill at 2x, and cache reads bill at each model's own cache-read rate, which differs by model. The Claude Cookbook orchestrator-pattern notebook applies this in Python, where `u` is a thread's `usage` and `PRICES` maps model IDs to dollar rates per million tokens:

```python
def counterfactual_cost(u, model):
    p = PRICES[model]
    cache = u.cache_creation
    return (
        u.input_tokens * p["input"]
        + (cache.ephemeral_5m_input_tokens if cache else 0) * p["input"] * 1.25
        + (cache.ephemeral_1h_input_tokens if cache else 0) * p["input"] * 2.0
        + u.cache_read_input_tokens * p["cache_read"]
        + u.output_tokens * p["output"]
    ) / 1e6
```

Hand pricing is for what-ifs; real bills come from `usage.list_cost`.